A service that reads a first-party Claude API key from its configuration needs a different credential once it moves to Anthropic's AWS-billed platform. The old key stays with the old organization, along with its workspaces and Claude Console settings. Give the service a newly created workspace, then pick a way to authenticate: AWS credentials, or an API key. If you pick a key, generate it in the AWS Console, not the Claude Console. These two options are the authentication methods for Claude Platform on AWS.